**At what points can I choose the inference geography for a Managed Agents session? I'd like to decide per run, ideally even after the session has started.**

Per run is possible, but only up to session creation. In Claude Managed Agents, the `inference_geo` pin, which selects the geography that serves model requests, is fixed for a session's lifetime and can't change mid-session. You have two places to decide it.

The first is the agent's `model` object. The second is a `model` override at session create, which sets or clears the pin for that one session. This override sets it:

```json
{"id": "claude-opus-5-6", "inference_geo": "us"}
```

An override that leaves `inference_geo` out clears the agent's pin for that session. To work under a different pin once a session is underway, create a new session.